An IT generalist at a small nonprofit is reworking the organization's website with Claude. The director insists on seeing the redesign before the public does, so he needs a way to show the work first and publish it afterward. He asks which tool pairs with the Claude plugin he is using.

WordPress Studio is the answer for the Build with WordPress plugin. The plugin's listing in the Claude plugin marketplace says: "Works with WordPress Studio for previews and deployment." Previews cover the director's review, and deployment covers the launch that follows approval.

He asks Claude for the WordPress changes, which activates the plugin's right skills automatically, and uses WordPress Studio alongside the plugin for the preview and deployment stages. The listing also credits the plugin's WooCommerce and Jetpack skills with letting users add commerce, preview and deploy.